A technical writer is preparing an onboarding note for new hires and wants a complete list of what they get after adding the company's database plugin to Claude Code. She needs the exact names.

The SingleStore plugin for Claude Code includes three skills and four slash commands. The skills are `singlestore-cloud-deploy` for cloud deployment, `singlestore-integrations` for connecting apps and tools, and `singlestore-knowledge` for fundamentals and performance.

The slash commands, whose names start with a slash, are these:

```
/singlestore-explore
/singlestore-local
/singlestore-query
/singlestore-setup
```

In that order, they summarize a database schema, explain how to run SingleStore Free in Docker, turn natural language into read-only SQL via MCP, and connect to SingleStore via hosted MCP. Her note can also mention the plugin's connector, which connects to `mcp.singlestore.com`.